**Q: I've been asked to document how long data from our Claude calls is kept by Anthropic. We go through Microsoft Foundry and have a few Azure subscriptions. At what level is this set, and who can tell me the current values?**

The unit is the Azure subscription. For Claude in Microsoft Foundry, Anthropic configures what it retains from calls separately for each subscription, so ask about every subscription that you use instead of treating one answer as valid for all of them.

You have two contacts for that question, and either one works: your Anthropic account team or your Microsoft seller. If your company also has a Claude Console organization, don't copy its retention settings into your document, because they don't apply to calls made through Foundry.